**A teammate says a Claude Managed Agents agent on Amazon Bedrock simply can't look anything up online, so my news-summary idea is dead. True?**

Only half true. Your teammate is right that the built-in `web_search` tool from the agent toolset isn't available on Amazon Bedrock, and neither is `web_fetch`. Searching is still possible by a different route: the agent can use AWS's Web Search Tool, which it reaches through Amazon Bedrock AgentCore Gateway.

So design the news-summary agent around that AWS tool for its searches and don't count on `web_search`. Managed Agents on Amazon Bedrock is in beta for all models, and the missing web tools are a limit of the platform, so choosing another model won't bring them back.